Suppose two maintainers in the Model Context Protocol (MCP) project have a disagreement that is not a Code of Conduct matter. Settling it is not a service offered by the Governance Working Group, since its v0.1 charter explicitly excludes such disputes and interpersonal conflict resolution. In the future, the Governance Working Group might scope out an escalation path for cases like this, without taking on the role of resolving them.